**Decision guide: adding and removing things in the Zoom Phone API**

Several Zoom Phone operations add or remove numbers, plans and users, and the right one depends on what is being changed. The choices below come from the Phone reference (`skills/rest-api/references/phone.md`) in the Zoom plugin, a partner-built plugin in Anthropic's knowledge-work-plugins repository.

**If the job concerns carrier reseller numbers,** use the four Carrier Reseller operations. On `/phone/carrier_reseller/numbers`, POST creates phone numbers (`createCRPhoneNumbers`), PATCH activates them (`activeCRPhoneNumbers`) and GET lists them (`listCRPhoneNumbers`). To delete one, send DELETE to `/phone/carrier_reseller/numbers/{number}` (`deleteCRPhoneNumber`).

**If a phone number should be attached to or detached from a common area,** use the Common Areas tag. POST `/phone/common_areas/{commonAreaId}/phone_numbers` assigns numbers (`assignPhoneNumbersToCommonArea`). DELETE `/phone/common_areas/{commonAreaId}/phone_numbers/{phoneNumberId}` unassigns them (`unassignPhoneNumbersFromCommonArea`).

**If a common area's calling plan is changing,** assign plans with POST `/phone/common_areas/{commonAreaId}/calling_plans` (`assignCallingPlansToCommonArea`). Unassigning goes by type, through DELETE `/phone/common_areas/{commonAreaId}/calling_plans/{type}` (`unassignCallingPlansFromCommonArea`).

**If users are joining or leaving the Dial by Name Directory,** stay on `/phone/dial_by_name_directory/extensions`. There POST adds users (`AddUsersToDirectory`), DELETE removes them (`DeleteUsersFromDirectory`) and GET lists the users in the directory (`ListUsersFromDirectory`).

The DELETE calls differ in how the path names their target:

| Removal | Final path segment |
|---|---|
| Carrier reseller number | `{number}` |
| Common area phone number | `{phoneNumberId}` |
| Common area calling plan | `{type}` |
| Directory users | `extensions`, with no parameter |